The contract-review skill in Anthropic's Small Business plugin tells Claude always to read the full document. For large PDFs, Claude is to use the `pages` parameter to read the file in chunks. The skill's gotchas file illustrates this with a 40-page agreement read as pages 1–10, 11–20 and 21–40. All chunks are to be analyzed before the summary is produced.